The merchant agent of Claude for commerce, an open-source blueprint for commerce agents on Claude, helps operators monitor a store in two ways. Its daily digest lists what needs attention, including low stock, slow movers, and order exceptions. Its performance explanations cover why a metric moved, which segment drove the move, and how the pace compares with a comparable period. An optional analysis delegate can run queries, but only read-only ones, and it works under a time and size budget.